**A root hash that never matches**

Every proof check fails in a meal-delivery company's new verifier. The code walks the hash list from last to first and compares the result with a signed statement saved the week before.

Both choices conflict with the response of `GET /v1/compliance/transparency_log/inclusion`, the Compliance API endpoint that proves an event is in the beta Access Transparency transparency log for eligible customers. Its JSON has four fields:

| Field | Meaning |
| --- | --- |
| `type` | Always `transparency_log_inclusion_proof` |
| `leaf_index` | The position, echoed from the request |
| `hashes` | Base64 sibling hashes of the audit path, from the leaf up to the root |
| `checkpoint` | The latest signed checkpoint |

The verifier should consume `hashes` in the order given, starting at the leaf. It should check the result against the `checkpoint` in the same response, because that is the one the proof verifies against, and the tree size is read from it.